# Self-test for Go developers building a Claude Tag admin tool

These exercises concern domain entries, the rules in a Claude Tag Bundle that allow or block requests. They apply to the Go SDK and the Claude Tag API, which is in beta for Claude Enterprise organizations only.

**1. Your tool changes an entry from block to allow. Which Go names does the request use?**
It sets `Action` and, inside `Match`, the fields `Ports`, `Methods`, and `PathPatterns`, all in one request. C# uses the same names. Elsewhere they differ: Java and PHP write `pathPatterns`, Ruby calls the methods list `http_methods`, and Rust calls the match object `request_match`.

**2. The tool reads an entry, edits it, and submits it as an update. What goes in the request?**
Only `Match` and `Action` go in. Leave out `Match.Condition`, which the API cannot set. In Go that field reads as `""` when the entry has no condition.

**3. A dashboard column should read "Needs approval". Can you fill it?**
No. An entry with an approval requirement is returned as a read-only block entry and refuses requests like any block entry, and nothing in its fields separates it from other read-only block entries.

**4. Does `ReadOnly` mirror the Read-only label in claude.ai?**
It does not. That label refers to the methods that an entry allows. `ReadOnly` is also independent of Claude Tag read-only mode. It marks entries that the API can read but not update or delete.

**5. The tool has added 480 entries and the next add fails with `400` and `domain_limit_exceeded`. Why?**
The Bundle already holds 500 entries. The count includes entries that people added, not just those that the tool created.